Kwame runs operations for a news site with a live reader-facing assistant and an overnight job that summarizes archives. He wants the overnight job kept on ordinary capacity, while the assistant may use whatever priority capacity is available.

Anthropic offers different levels of service for API requests, and in the Claude Messages API (`POST /v1/messages`) the optional `service_tier` parameter makes the choice per request. It determines whether the request uses priority capacity (if available) or standard capacity, and it accepts two values, `"auto"` and `"standard_only"`. Kwame puts this in the overnight requests:

```json
{"service_tier": "standard_only"}
```

The assistant's requests get the other value:

```json
{"service_tier": "auto"}
```

The condition "if available" matters for his planning, because priority capacity is used only when it is available to the request.